Midway through drafting a school's weekly lunch menus, an agent starts using last term's ingredient list. The developer is attached to the Claude Managed Agents session with `ant beta:sessions connect <session-id>`, the `ant` CLI's live terminal view, and wants to stop it and give a three-line correction.

Esc comes first: it interrupts the running agent by sending a `user.interrupt` event. He then types the correction in the input line. Enter sends the input as a `user.message` event, so pressing it after the first line would send only that much. To add lines, he uses Alt+Enter or Ctrl+J, each of which inserts a newline, and presses Enter when the message is complete.

Ctrl+C would be the wrong key here, because it detaches the terminal and leaves the session running. None of this steering is available when the session is `terminated` or archived, since the connection is then read-only.